Devi is a freelance content manager for a bicycle repair chain. This month she has to work out which search terms are worth targeting, outline articles, draft several blog posts and add machine-oriented material to the site. Her worry with automation is that a half-finished draft might go live under the client's name.

Hermoso SEO & AI Search, a plugin in the Claude marketplace, lists capabilities that match her workload. According to its listing, it can research keywords, write briefs and blog posts, and write llms.txt and structured data. On publishing, the listing attaches a condition: the plugin will "write briefs and blog posts and publish them after you approve them." For Devi, the sequence could run from keyword research to a brief to a drafted post, and by the listing's account nothing would be published until she had approved it.